Git 2.31 is the minimum version for one of Claude Code's plugin commands on machines where git is installed. The rule came in with release 2.1.283 on September 25, 2026: if the installed git is older, Claude Code refuses the run and prints a message naming the version. The command subject to this check is `claude plugin eval`.